Developers notified on September 30, 2026 that their Sonnet model would leave the Claude API had two things to find: a new model ID and instructions for switching. The outgoing model was Claude Sonnet 4.5 (`claude-sonnet-4-5-20250929`), with a retirement date of November 30, 2026. Anthropic's recommendation for the new ID was `claude-sonnet-5-6`, and it directed developers to the Claude Sonnet 5.6 migration guide for the steps.